Why would a successful Claude API request that uses adaptive thinking come back with a tool call and no `thinking` block? One explanation is the `tool_choice` setting. Types `any` and `tool` compel a call, and Claude skips thinking for a compelled call. This mode is called forced tool use. On models that accept it, for example Claude Opus 5, pairing it with adaptive thinking is allowed, yet the forced response still holds no thinking content. Manual extended thinking (`thinking: {type: "enabled"}`) is a different case, because pairing it with a forced call returns an error.